Helene maintains an internal messaging system and has already told Claude that it can answer through her bridge. Now she needs the code that runs at the moment Claude decides to answer.

Her bridge is a Claude Code channel, an MCP server connecting outside systems to a session (research preview; Team and Enterprise organizations must explicitly enable channels). The `CallToolRequestSchema` handler, imported from `@modelcontextprotocol/sdk/types.js`, runs when Claude invokes a tool:

```ts
mcp.setRequestHandler(CallToolRequestSchema, async req => {
  if (req.params.name === 'reply') {
    const { chat_id, text } = req.params.arguments as { chat_id: string; text: string }
    send(`Reply to ${chat_id}: ${text}`)
    return { content: [{ type: 'text', text: 'sent' }] }
  }
  throw new Error(`unknown tool: ${req.params.name}`)
})
```

This TypeScript checks the tool name, reads `chat_id` and `text` from the arguments, sends the message, and returns `sent` to Claude. Any other tool name throws an error. `send()` is her own outbound function, such as a POST to the chat platform.